**New to Bedrock here. Every Claude Code example has a model ID starting with `us.`, like `us.anthropic.claude-sonnet-4-6`. Is that part of the model's name? We run in GovCloud, so do I copy it as is?**

The `us.` portion is a cross-region inference profile prefix placed in front of the rest of the Amazon Bedrock model ID, and it changes with your setup. Anyone who uses a different region prefix, or who uses application inference profiles, should adjust the IDs before pinning them in Claude Code.

In your case, don't copy it unchanged. AWS GovCloud regions use the `us-gov.` prefix, so put `us-gov.` where the examples show `us.` when you set variables such as `ANTHROPIC_DEFAULT_SONNET_MODEL`.